Nothing in the code of a brewery's production-scheduling agent ever edits its tools, yet long conversations on Claude Mythos 5.1 sometimes break with a 400 error. The agent fetches its tool list from an MCP server before each request, and the server recently began offering an extra tool.

Claude Mythos 5.1 has preserved thinking: a `thinking` block's `signature` records the set of `tools` along with the `system` prompt and earlier messages, and the Claude API requires a match on replay. An MCP tool list that isn't pinned can differ between two requests of one conversation. That is an indirect edit, even though the agent's own code rewrote nothing, so this harness does need migration.

A changed tool set is a one-time fix. Adding or withdrawing a tool has an append-only form, `tool_addition` or `tool_removal`, with the entry left in `tools`. Merely reordering the `tools` array is not an edit.